The Fastmail MCP server, listed in the Claude marketplace for Fastmail customers and accounts, includes these email-related tools:

```
search_email
read_email
read_thread
draft_email
archive_email
delete_email
list_folders
```

They form part of the server's 24 tools. MCP, the standard that the server follows, is an open standard for how AI clients talk to external data and tools.